Whether an escape-room puzzle is fun can be learned only by booking a group of testers for an evening. A studio that drafts puzzles with Claude cannot afford that after each prompt change, though it can cheaply check that every clue leads to a single answer.

The `/claude-api hillclimb` flow, which improves an app through repeated rounds against a fixed eval, allows this kind of substitute. A behavioral proxy, a cheaper signal scored in place of the true goal, may stand in when the real outcome is too expensive to measure every round.

Two conditions come with it. The proxy is declared at the start, so everyone knows that the round-by-round score reflects clue solvability and not enjoyment. At the end, the winning variant gets one run on the real eval, which for this studio means one session with testers.